A sailing-route planner built on Claude Haiku 5.5 replays each voyage's conversation on every turn. Its developer wanted to learn whether earlier reasoning survives the app's history handling, so she added a `block_binding` object to `thinking` in a raw HTTP call to the Messages API. The reply was a 400 ending in `block_binding: Extra inputs are not permitted`, and she filed it as proof that the history was broken.

That error proves nothing about the history. `block_binding` controls preserved thinking, the check that each replayed `thinking` block still matches the system prompt, tools and messages that preceded it. The object is a beta feature and is valid only under its header. Today, a request without the header gets this 400, which does not mean the check ran. The missing piece is one line:

```http
anthropic-beta: thinking-binding-controls-2026-08-01
```